**Q: Once the assumptions are scored, which warning signs does the Bio-Research plugin's risk skill look for?**

Phase 4, Risk Profile Evaluation, of the Risk Assessment and Assumption Analysis skill in Anthropic's Bio-Research plugin names four red flags for Claude to identify. Risk levels run from 1 to 5, where 4 means unlikely and 5 very unlikely.

- The Late High-Risk Problem is a level 4-5 assumption that won't read out until more than 18 months in.
- The Multiple Miracles means more than 2-3 assumptions sit at level 4-5.
- The Dependency Chain is a set of high-risk assumptions stacked in sequence.
- The Ostrich Pattern is starting with low-risk work while avoiding the high-risk tests.